# Worked example: a video clip meets the fair-use gate

Suppose that a company owns a published promotional video and finds an excerpt of it inside a critical review on YouTube. Its counsel runs the takedown skill from the ip-legal plugin in Anthropic's claude-for-legal repository:

```
/ip-legal:takedown --send
```

Send mode drafts a DMCA §512(c)(3) notice. Its first step identifies the copyrighted work and its second identifies the infringing material and its location. The third is the fair-use gate, which must be passed before the fourth step, good-faith belief.

The gate comes from *Lenz v. Universal Music Corp.*, 801 F.3d 1126 (9th Cir. 2015). As the skill presents the case, a copyright holder has to consider fair use before sending, even when the conclusion is "not fair use." The skill describes this as a step of consideration that the sender must take and can prove having taken, and not as a judgment about fair use.

Counsel gives a read on each of the four factors:

1. **Purpose and character** covers whether the use is commercial or transformative, or is criticism, comment, news reporting, teaching, scholarship or research. The review is criticism.
2. **Nature of the copyrighted work** asks whether it is factual or creative, published or not. The video is creative and published.
3. **Amount and substantiality** asks how much is used and whether it is the heart of the work. The excerpt is short.
4. **Effect on the market** asks whether the use substitutes for the original or harms a derivative market. Counsel sees no clear substitution.

Offered unlikely, debatable or likely, counsel chooses debatable. The answer is recorded in the notice file, and the skill directs Claude not to draft but to route the matter to attorney review, since a takedown on protected fair use is the exact exposure that §512(f) creates.